`allowedProviders` is the managed Claude Code setting (v2.1.285 or later) that lists which services a machine may use to reach Claude, such as the Anthropic API or Amazon Bedrock. Its check has limits. The list doesn't judge a cloud provider's credential variables or tenancy variables. It also doesn't judge the network path, which includes `HTTPS_PROXY` and certificate settings.